Hostinger Connector, the plugin for deploying, managing and monitoring Hostinger services from Claude Code, holds the Verified developer tier in the Claude marketplace. In that marketplace, Verified plugins are ones that come from developers whose identity Anthropic has verified, so the label on Hostinger Connector concerns the identity of the developer behind it.